**Q: Can we keep our own record of Claude Desktop activity in a third-party deployment, or does telemetry only go to Anthropic?**

You can keep your own. Claude Desktop on third-party (3P) can send an OpenTelemetry export to a collector that your organization runs, which lets you maintain your own audit trail.

This connection is off until you set it up, so nothing arrives at your collector on a default install. It's a separate path from the crash reports and product analytics that the app sends to Anthropic by default, which you turn off with `disableEssentialTelemetry` and `disableNonessentialTelemetry`.